Back from a trade show, a field marketer holds a list of attendees and wants to know which ones fit the kind of customer his company sells to. He would also like to find more companies resembling his best account. The `prospect` skill in the Common Room plugin does both jobs.

He can paste the list and say "qualify this attendee list." The skill qualifies it against his ICP (ideal customer profile), and he can save the fits to a segment. For lookalike search he says "find companies like [X]," then narrows the results through iterative refinement.

The skill distinguishes net-new companies, which are ProspectorCompany records, from existing accounts, which are Organization records. Prospector firmographics fill in the details for net-new results.